The two delivery rules called *at least once* and *best effort* apply to every span that the Claude API exports through OpenTelemetry to a destination (an OTLP endpoint added to the organization). Under the first rule, the same span can reach the destination more than once, and the trace ID and span ID identify the copies to remove. Under the second, a span can go missing before delivery, and the API has no way to send a lost span again.